# Adaptive thinking and effort in the Claude Messages API

Thinking is a Claude API capability that can help the model with very hard tasks. In adaptive thinking, requested with `thinking: {"type": "adaptive"}`, the developer does not allot a number of tokens. Claude itself determines whether a request calls for thinking and how much.

The developer still has a control over depth: the `effort` parameter, which lives inside `output_config`. Its five levels, ordered from the least thinking to the most, are `low`, `medium`, `high`, `xhigh`, and `max`. The top two, `xhigh` and `max`, are available only on models that support them. A request for medium effort carries these two fields:

```json
{
  "thinking": {"type": "adaptive"},
  "output_config": {"effort": "medium"}
}
```

On nine models, adaptive thinking is permanently active and cannot be switched off:

- Claude Fable 5.2 (`claude-fable-5-2`), Claude Fable 5.1 (`claude-fable-5-1`), and Claude Fable 5 (`claude-fable-5`)
- Claude Mythos 5.2 (`claude-mythos-5-2`), Claude Mythos 5.1 (`claude-mythos-5-1`), and Claude Mythos 5 (`claude-mythos-5`)
- Claude Opus 5.6 (`claude-opus-5-6`) and Claude Opus 5.5 (`claude-opus-5-5`)
- Claude Sonnet 5.6 (`claude-sonnet-5-6`)

"Always on" describes the mode and does not promise a `thinking` block in every response. A response can place `thinking` content blocks ahead of its `text` content blocks, but under adaptive thinking Claude may skip thinking when a request doesn't need it. That response contains no `thinking` block at all. Because the answer can therefore sit at different positions in the `content` array, client code should pick blocks by their `type` value.